# Worked example: approving an expense in Zoom Team Chat

zoom-erp-chatbot-sample (github.com/zoom/zoom-erp-chatbot-sample) connects Zoom Team Chat to an Enterprise Resource Planning (ERP) system. According to the Team Chat samples reference in the Zoom plugin of Anthropic's knowledge-work-plugins repository, it offers Oracle ERP API integration, cron-scheduled notifications, approval workflows and threaded conversations, and it is the recommended sample for enterprise integrations and workflows. This example traces an approval for an expense whose ID is 42.

**Step 1: the bot asks.** It sends a message with a heading, a `fields` block of expense details and an `actions` block containing two buttons.

```javascript
{
  "head": { "text": "Expense Approval Required" },
  "body": [
    { "type": "fields", "items": expenseFields },
    {
      "type": "actions",
      "items": [
        { "text": "Approve", "value": `approve_${expenseId}`, "style": "Primary" },
        { "text": "Reject", "value": `reject_${expenseId}`, "style": "Danger" }
      ]
    }
  ]
}
```

For expense 42, the button values become `approve_42` and `reject_42`.

**Step 2: the user clicks Approve.** The click arrives as an `interactive_message_actions` event.

```javascript
case 'interactive_message_actions': {
  const action = payload.actionItem.value;
  const [decision, expenseId] = action.split('_');
  
  await updateERPStatus(expenseId, decision);
  await sendConfirmation(payload.toJid, decision);
}
```

**Step 3: the handler decodes the value.** Splitting `approve_42` at the underscore sets `decision` to `approve` and `expenseId` to `42`.

**Step 4: the result is recorded and confirmed.** `updateERPStatus` runs first with the expense ID and the decision. Then `sendConfirmation` is called with `payload.toJid` and the same decision. Had the user clicked the "Danger"-styled Reject button, the same code would have run with `decision` equal to `reject`.